**Routine creation from a conversation (Claude Code on the web)**

Routine creation from a conversation in Claude Code on the web was improved in the Claude Code 2.1.268 release notes (September 10, 2026). When the newly created routine had no connectors, Claude said so and explained how to add them. Earlier, Claude had only confirmed the routine in that case.